`--model`, `--thinking`, `--max-iters` and `--skip-preflight` are among the command-line flags of `python -m computer_use`, the agent in Anthropic's computer-use-best-practices quickstart (claude-quickstarts repository). The first has four built-in model IDs, the second takes one of five levels, the third takes a number and the last takes no value:

```
--model {claude-haiku-4-5,claude-sonnet-4-6,claude-opus-4-6,claude-opus-4-7}
--thinking {off,low,medium,high,max}
--max-iters N
--skip-preflight
```